**We're about to run a big evaluation of Claude using our existing OpenAI SDK harness. Which rate limits should I plan around?**

Plan around Anthropic's standard limits for the `/v1/messages` endpoint. Requests sent through the OpenAI SDK compatibility layer, which lets an official OpenAI SDK call the Claude API, follow those limits even though your code calls Chat Completions (`POST /v1/chat/completions`).

Your harness can watch headers while it runs. `x-ratelimit-remaining-requests`, `x-ratelimit-remaining-tokens` and `retry-after` are fully supported. The limits themselves appear in `x-ratelimit-requests` and `x-ratelimit-tokens`, because OpenAI's `x-ratelimit-limit-requests` and `x-ratelimit-limit-tokens` headers are not returned.